A charity's donor-letter generator emails the treasurer whenever a batch pauses. Most emails turn out to be false alarms caused by volunteers pressing Stop.

The batches are dynamic workflow runs in Claude Managed Agents (beta), where the agent spreads many-piece work across threads. The pause event, `workflow_run.status_idle`, doesn't say whether the session's budget or your interrupt caused it, so the email needs a second check:

- Read the session's `stop_reason`. A value of `budget_reached` means the budget paused it.
- While the session reports `requires_action` instead, because a call is waiting on your client, look for a `session.thread_status_idle` with `stop_reason` `budget_reached` from one of the session's threads.
- In that same case you can alternatively compare the session's `usage.list_cost` with its budget, whose amount is in cents ("500" is $5).

Email the treasurer only when a check points to the budget.